**The review item came back fine, but `details.content` is null. Now what?**

Read `content_unavailable_reason`, which sits next to it in `details`. In review items from the Claude API's beta Compliance API endpoint `GET /v1/compliance/review/items/{item_id}`, that field is set whenever `content` is null and has one of these types:

- `not_captured`: no copy of the message was stored.
- `stored_copy_unavailable`: a copy was stored, and it can't be returned.

New reason types can appear, so handle unknown ones. The message details also carry `message_id` (such as `msg_...`) and `model`, the model that the call named, which is null when none was recorded.